**`asyncio.create_subprocess_exec` as a sandbox launcher**

`asyncio.create_subprocess_exec` can start a per-session container for self-hosted Claude Managed Agents (beta) from Python, given a claimed item `work`:

```python
SANDBOX_ENV = (
    "ANTHROPIC_ENVIRONMENT_ID",
    "ANTHROPIC_WORK_ID",
    "ANTHROPIC_SESSION_ID",
    "ANTHROPIC_WORK_SECRET",
    "ANTHROPIC_BASE_URL",
)
env = os.environ | {
    "ANTHROPIC_WORK_ID": work.id,
    "ANTHROPIC_SESSION_ID": work.data.id,
    "ANTHROPIC_WORK_SECRET": work.secret or "",
}
forward = [arg for name in SANDBOX_ENV for arg in ("-e", name)]
launcher = await asyncio.create_subprocess_exec(
    "docker", "run", "--rm", "--detach", *forward, "your-image", env=env
)
await launcher.wait()
```

Each variable gets a `-e` flag, and `ANTHROPIC_BASE_URL` is forwarded only when the host has it set. Your own launcher can replace `docker run`. Never forward the environment key or your API key.